`POST /v1/organizations/users/{user_id}/sign_out`, a beta Admin API endpoint, is the lighter alternative to removing a Claude Enterprise member. It fits three situations: a lost or stolen device, a security incident, and an account that is being investigated before a removal decision. The person is signed out of Claude on every browser and device, while their membership, seat and role stay as they were. Nothing blocks their return, though, as they can sign in again right away.